**Why doesn't the model name that keys my usage entry match `canonicalModel`? I'm on the TypeScript Agent SDK and assumed they'd be identical.**

They are allowed to differ. Each `ModelUsage` entry, the per-model usage statistics in a result message, is keyed by a raw model string. That string might be an alias or an ID specific to one provider. The `canonicalModel` field holds the canonical model ID instead, and that is the ID the pricing lookup uses. A mismatch is therefore expected when the key is, for example, a provider-specific ID or an alias.

If you need to know which model ID was used for the price lookup, read `canonicalModel` rather than the key. The field is optional and requires Claude Code v2.1.218 or later, so handle the case where it is missing.